**Our audit script follows each `spend_limit_id` to its record and labels null amounts "no cap." A coworker says that's unsafe. Who's right?**

Your coworker is. In the Claude Enterprise Spend Limits API, `GET /v1/organizations/spend_limits/{spend_limit_id}` is the correct way to inspect the configured row that a `spend_limit_id` field points to. On that row, however, a null `amount` says only that no numeric limit is set. It doesn't reveal whether the member is unlimited or held to their plan's included usage.

For that, read the member's row from `GET /v1/organizations/spend_limits/effective`. There, `null` means unlimited and `"0"` means no use beyond included usage. Label nulls on configured rows "not set," and take the real status from the effective row. Both calls need an Enterprise Admin API key with `read:spend_limits`.